# How to deny a Connector Request with curl

These steps use the Deny Connector Request endpoint of the Claude API's Connectors API. The API is in beta and limited to Claude Enterprise organizations; Claude Platform (Claude Console) organizations and organizations with HIPAA readiness enabled do not have it. A Connector Request is the set of requests that members made for one connector in the connector directory, and denying it denies everyone waiting.

1. **Get the right key.** The endpoint accepts an Admin API key with the `write:connector_requests` scope. Put it in `ANTHROPIC_API_KEY`.
2. **Find the connector's directory ID.** This is the ID of its listing in the connector directory, prefixed `mcpd_`. It appears as `directory_connector.id` on Connector Requests and on Connector Request Blocks. Put it in `DIRECTORY_CONNECTOR_ID`.
3. **Send the call.**

```bash
curl https://api.anthropic.com/v1/organizations/connector_requests/$DIRECTORY_CONNECTOR_ID/deny \
    -X POST \
    -H 'anthropic-version: 2026-10-21' \
    -H 'anthropic-beta: ce-connectors-2026-09-16' \
    -H "Authorization: Bearer $ANTHROPIC_API_KEY"
```

Keep the `anthropic-beta` line on every request. Leaving it out produces a `404`, the same answer as for an endpoint that does not exist.

4. **Read the response.** A `200` returns the Connector Request, a `BetaConnectorRequest` object whose `type` is `connector_request`. Its other top-level fields are `blocked`, `connector_id`, `created_at`, `directory_connector`, `latest_requested_at`, `resolution_id`, `resolved_at`, `resolved_by` and `status`. The nested `directory_connector` object holds `id`, `description`, `directory_url`, `name`, `type` and `url`.

The command above sends no body, so `block` keeps its default of `false` and this call sets no block on the connector.